Withdrawing a recorded claim in `/math-proof:siege` (math-proof plugin) takes a new line, not an edit: the judge appends a RETRACT line giving the entry's number, and nothing else removes that entry from force. The record only grows, with new lines added word for word and numbered on the judge's behalf, whereas the running summary gets rewritten. This append-only record of PROVED, REFUTED and OPEN claims is called the claims ledger.